Two features can each be switched on separately, and the way one initializes or chooses its resources can leave the other unusable or unverified while that other feature's code can still be reached. The Configuration Interaction Audit, stage 3 of the attack-surface-analysis skill in Claude Code's Claude Security plugin, lists this situation among its patterns to check and names it feature collision.